**Taking Claude Code's launch out of the critical path**

To keep a user's first prompt from waiting on process launch, split the work into two steps. At boot, have the TypeScript Agent SDK spawn and initialize Claude Code and keep the handle it gives back. When the prompt shows up, pass it to the handle's `.query()` method, which writes it to the process that is already running. The first step is a call to `startup()`, with options such as `maxTurns` supplied at that point.

```typescript
import { startup } from "@anthropic-ai/claude-agent-sdk";

const warm = await startup({ options: { maxTurns: 3 } });

for await (const message of warm.query("What files are here?")) {
  console.log(message);
}
```